A sub-second spindle-load curve would make an entity workbook impossible to open, and it does not hang off any of the anchor entities that the join is built around. For those two reasons, high-frequency sensor traces are kept out of the joined file in the claude-for-manufacturing plugin. The skill that needs them, `root-cause-capa`, goes to the raw historian export instead. The file they are excluded from is the consolidated dataset emitted by `data-consolidate`, whose contract omits a sensor tab on purpose.